A Priority Tier commitment needs attention when an organization migrates from Claude Opus 4.8 to Claude Fable 5.2. The older model, `claude-opus-4-8`, supports Priority Tier, and the newer one, `claude-fable-5-2`, doesn't. An organization that holds such a commitment has to plan capacity separately for the workloads it moves to Claude Fable 5.2.